Appending the full `response.content` is required on each turn that continues a manual agentic loop on the Claude API, because it preserves the `tool_use` blocks in which Claude requested its tools.

```python
messages.append({"role": "assistant", "content": response.content})
```

The results need matching care: every `tool_result` that your code sends must include the `tool_use_id` of the call it answers.